# Multipart upload compared with JSON URL submission in the Zoom Scribe Fast Mode proxy

The Fast Mode Node Example in the Zoom plugin's scribe skill has a single route, `POST /transcribe`, which can hand media to Zoom Scribe in two forms. The handler chooses by checking `req.file`, which holds the upload that the `multer` middleware `upload.single('file')` has accepted into memory storage.

| | File uploaded | No file uploaded |
|---|---|---|
| Recommended when | The caller uploads a file to your backend | The caller already has a URL-accessible media file |
| Body sent to Zoom | Multipart `FormData` | JSON |
| `file` value | A Blob of the uploaded buffer, with the original filename | `req.body.file` |
| `config` value | A form field holding the JSON-stringified config | A property of the JSON body |
| `Content-Type` set in code | None | `application/json` |

The multipart branch builds its body like this:

```js
const form = new FormData();
form.append('file', new Blob([new Uint8Array(req.file.buffer)]), req.file.originalname);
form.append('config', JSON.stringify(config));
```

The JSON branch uses this body instead:

```js
body: JSON.stringify({
  file: req.body.file,
  config,
}),
```

Both branches share the same `config`, the object of transcription settings that the handler creates before it branches:

```js
const config = {
  language: req.body.language || 'en-US',
  word_time_offsets: true,
  channel_separation: false,
};
```

Only `language` comes from the caller, and it falls back to `'en-US'` when the request body supplies none. The example fixes `word_time_offsets` at `true` and `channel_separation` at `false` whichever form is used.